pypdfium2, the Python binding for Chromium's PDFium library, renders a PDF page to an image in a few calls. `pdfium.PdfDocument` loads the file, and a zero-based index selects a page, so `pdf[0]` is the first one. `page.render()` returns a bitmap: `scale=2.0` gives higher resolution and `rotation=0` means no rotation. `to_pil()` converts the bitmap into a PIL image, which can then be saved. The PDF skill reference in anthropics/skills shows the steps like this:

```python
import pypdfium2 as pdfium
from PIL import Image

pdf = pdfium.PdfDocument("document.pdf")
page = pdf[0]  # First page
bitmap = page.render(
    scale=2.0,  # Higher resolution
    rotation=0  # No rotation
)
img = bitmap.to_pil()
img.save("page_1.png", "PNG")
```